**Q: I'd assume a security-conscious company like Thomson Reuters waits months before it can even try a new Claude model. Is that the case?**

It isn't, by the company's own account. Thomson Reuters CTO Joel Hron said in Anthropic's case study, "Amazon Bedrock lets us test new models the day they're released. It's essential to our development process." The case study says Amazon Bedrock enables Thomson Reuters to rapidly test and deploy new Claude models while it maintains strict security standards, with Bedrock supplying the security infrastructure needed for sensitive professional data.